To use the same model, system prompt, tools, MCP servers and skills for many tasks, a developer on Claude Managed Agents does not redefine them for each run. Those settings are defined a single time and then referenced by ID across sessions, a session being one running instance working on a task. The concept that holds this reusable configuration is called the agent, one of four core concepts of the beta product.